`workflow_run.status_ended` closes the status sequence of a dynamic workflow run in Claude Managed Agents (beta): it is always the run's last status event. Alongside `workflow_run_id` it carries `result`, a union on `type` with these shapes:

```
{"type": "completed"}
{"type": "stopped"}
{"type": "error", "error": {"type": ..., "message": ...}}
```

Only the `error` shape has a nested `error` object. A `completed` result says that the workflow finished, which is not a sign that the work passed. New `result.type` values can be added.